**Get Google-Managed Project Data Controls** is a beta endpoint of the Claude API. It returns a Google Cloud project's encryption keys and storage buckets for Claude on Google Cloud's Agent Platform, and it includes the status of each region. The request uses the GET method, and the project is identified by the `project_number` path parameter:

```
GET /v1/organizations/providers/google/projects/{project_number}/data_controls
```